Code that waits for a farewell message from an interrupted subagent would wait in vain if that subagent was parked on a tool call. In a Claude Managed Agents (beta) multiagent session, interrupting a child thread in `requires_action` skips sampling altogether. The server resolves the outstanding calls with error results, and the signal to watch for is a fresh `session.thread_status_idle` carrying `stop_reason: end_turn`. Threads that belong to a workflow run respond to `user.interrupt` under different rules.